One failure in the move to `anthropic` Python SDK 1.x makes no noise: tools that watch or fake HTTP keep loading, yet they stop reacting to the SDK's calls. The cause is the SDK's switch from `httpx` to its fork `httpx2`, while the tools go on patching the old module. Affected tools include `pytest-httpx`, `respx`, `vcrpy`, the Sentry `httpx` integration and the OpenTelemetry `HTTPXClientInstrumentor`. The cure is `httpx2.alias_httpx()`, which makes `import httpx` resolve to `httpx2`. It has to run earlier than any import of those tools or of `httpx`.